**Producing a ramp-up guide for a teammate with Claude Code**

A user who wanted to help a teammate get up to speed could have Claude Code build a guide from that user's own local Claude Code usage. The capability arrived on April 10, 2026, in version 2.1.101, and the slash command that generated the teammate ramp-up guide was `/team-onboarding`.